Claude API version `2026-10-21` is reached from Python by upgrading the `anthropic` package. The Anthropic Python SDK ties the API version of its requests to its own major version, so moving to this API version means moving to a major release that uses it. The earliest SDK release whose requests use `2026-10-21` is version 2.0.0.